Extracting data, verifying it and compiling a final table are different jobs, and each can be handled by an agent with a short, focused prompt and just the tools that job calls for. Claude Managed Agents (beta) supports this split: rather than loading a single agent with all tools, a lead agent hands each piece to a specialist on its roster, the list of agents it can spawn. The feature for arranging work this way is the multiagent session.